**When a relative server path doesn't work**

Suppose `./server/weather.rb` fails to get the Ruby client from the Model Context Protocol (MCP) "Build an MCP client" tutorial connected to its server. After double-checking the location for mistakes, look at the file's ending, because the client uses the extension to determine the script type: Ruby servers end in .rb, Node.js servers in .js and Python servers in .py. If the relative form still isn't working, give `client.rb` the absolute path instead:

```bash
bundle exec ruby client.rb /Users/username/projects/mcp-server/weather.rb
```